**I keep sitting at my terminal approving Claude Code one step at a time on long jobs. I heard Anthropic's Advanced Patterns webinar deals with getting it to run multi-step work more on its own. Is that right?**

That's right. One of the topics in Anthropic's on-demand webinar "Claude Code Advanced Patterns: Subagents, MCP, and Scaling to Real Codebases" is how two Claude Code features, subagents and hooks, turn it into an orchestrator, meaning something that coordinates multi-step work. The session names three things this makes possible: running tasks in parallel, enforcing guardrails, and chaining tool calls, all "without babysitting every step."